**When someone else asks Claude for something in your task's thread**

Suppose you ask Claude in a Slack channel to find a free slot on your calendar, and a colleague then posts a request of their own to Claude in that thread. Being in your thread doesn't give their request your calendar. Your calendar is a personal connector, a tool on your own claude.ai account, and Claude Tag (Claude in Slack) reserves it for your requests. What the colleague's request runs with is the access an admin applied to the channel.